The Unthread plugin, according to its Claude marketplace listing, supports three kinds of work directly from Claude. Users can search conversations, monitor SLAs (service-level agreements), and analyze support metrics. These capabilities are the listing's own description of the plugin, which it presents under the tagline "Manage and automate your support tickets".